Consider two calls in a project moving to the `anthropic` Python SDK 1.x, both sending Claude API version `2023-06-01` and both pinning Claude Haiku 4.5, which accepts sampling settings on that version. One carries a value that nothing in the code explains. The other feeds an A/B comparison of that value. Only the second has the visible dependence that justifies keeping it; a documented determinism requirement would count as well. The first gets the standard treatment for `temperature`, `top_p` and `top_k`, which is removal. A different API version or a rejecting model would rule out both.